# Reference: settings and keys in the self-hosted Claude Managed Agents Compose stack

The Docker Compose development stack for self-hosted Claude Managed Agents takes its secrets from `.env`, which sits beside `docker-compose.yml`.

| Variable | Purpose | Origin of the value |
|---|---|---|
| `CMA_PG_USER` | Database role; the stack won't start if it's missing | `cma_server` |
| `CMA_PG_PASSWORD` | Database password | `openssl rand -hex 32` |
| `ANTHROPIC_API_KEY` | Claude (Developer) API key for the server's model calls | Claude Console |
| `CMA_SERVER__API_KEY` | Server API key that applications send | `openssl rand -hex 32` |
| `CMA_STORE__CREDENTIALS_ENCRYPTION_KEY` | Encrypts the server's stored secrets | `openssl rand -base64 32` |
| `CMA_SANDBOX_CPUS` | Set on a host with fewer than two CPUs | The host's CPU count |

Three values come from `openssl`, so the machine that runs Docker needs it. The same machine needs the `ant` CLI and the latest Docker Engine with the `docker compose` plugin, not the older `docker-compose`.

## One name, two keys

`ANTHROPIC_API_KEY` holds different values in two places. Inside `.env`, it's your Claude API key. In the terminal where you run `ant`, it's the server API key, because `ant` is acting as a client of your server:

```bash
export ANTHROPIC_BASE_URL=http://127.0.0.1:8400
export ANTHROPIC_API_KEY=$(grep '^CMA_SERVER__API_KEY=' .env | cut -d= -f2)
```

Without these two variables, `ant` calls the hosted service. A shell that forgets variables between commands needs both set again in every `ant` command. Run `docker compose up` from a different terminal, since Compose would otherwise pass these values to the server.